**I thought agent loops ruled out the Batch API. True?**

*We enrich records in the background with Claude, and each one takes a few lookups through tools.*

A tool loop doesn't have to rule it out. When no one is waiting on the response, the Batch API is the cost lever, and if necessary you can flatten the loop into one request. Flattening means pre-fetching the inputs that the tools would have returned and supplying them up front. Skip this in two cases: when a user is waiting, since batch adds latency, and when flattening changes how the model reasons. Background enrichment clears the first test. For the second, compare the flattened version with the looped one on your eval.